A user knows that biking.mp4 sits in their Movies folder, but Claude does not have that context. When the request is "convert biking.mp4 to mov format" and the Model Context Protocol (MCP) tool expects a path to a local video file, Claude can pass along nothing more than the bare filename, because searching the whole file system is beyond its reach. The MCP feature that closes this gap is roots, which grant the server specific folders and give Claude known directories in which to look.